# Worked example: reading a Claude Approvals organization policy

A Claude Approvals organization policy is one `.claude/approvals.yml`, stored in the `claude-config` repository, that sets pull request rules across a GitHub organization. Acme wants two people on every change, and a security reviewer on changes to review rules.

```yaml
# .claude/approvals.yml, in claude-config
version: 1
mode: observe  # Remove this line to begin enforcement
rules:
  - purpose: "By default, a change takes two people."
    paths: ["org:**", "!org:sandbox/**"]
    verdict: { claude: comments, seats: 2 }
  - purpose: "A change to the review rules takes someone from security."
    paths: ["org:**/.claude/**", "org:**/REVIEW.md", "!org:sandbox/**"]
    nested: inherit
    verdict: { claude: comments, seats: [{ count: 1, from: [acme/security, "!pr/authors"] }] }
```

**The paths.** `"org:**"` reaches all files in all repositories, and `"!org:sandbox/**"` drops the `sandbox` repository from the rule in which it appears. `"org:**/.claude/**"` finds a `.claude` folder at any depth in every repository. To target only its web projects, Acme could write `"org:web-*/src/**"`, the top-level `src` folder of repositories named with a `web-` prefix. Leaving off `org:`, as in `"src/**"`, would match inside `claude-config` and nowhere else.

**The security seat.** One approver must come from `acme/security` and must not be a known author. Known authors are the accounts GitHub names as having written or pushed a commit or opened the pull request; on a fork's pull request, Approvals can miss the pusher. A security team member listed solely in a `Co-authored-by` line can still approve. So can one whose agent wrote and pushed the commits and opened the pull request from another account.

**Cost if extended.** Neither rule uses Code Review or a custom classifier. Should Acme add either to a rule, it can be billed for runs in every repository that rule matches, and observe mode does not prevent that.